**Trust conditions in the EFS S3 template: organization, external ID, role name and purpose**

An IAM trust policy decides who may assume a role. The CloudFormation template for an Enterprise Frontier Safeguards (EFS) customer-held Amazon S3 bucket on Claude Platform has seven of them, one each for the roles named `anthropic-efs-${RoleDigest}-` followed by `ingest`, `read`, `maintenance`, `media-erasure`, `verify`, `transcripts` or `review`. The `sts:AssumeRole` condition of the review role shows the pattern:

```yaml
Condition:
  StringEquals:
    aws:PrincipalOrgID: o-xxxxxxxxxx
    sts:ExternalId: {"Fn::If": [HasUserProfileId, {"Fn::Sub": "anthropic-efs:${OrganizationId}:${UserProfileId}"}, {"Fn::Sub": "anthropic-efs:${OrganizationId}"}]}
    sts:SourceIdentity: [anthropic-efs-review-cases, anthropic-efs-review-responses, anthropic-efs-review-removal]
  ArnLike: {"aws:PrincipalArn": "arn:aws:iam::804820989669:role/anthropic-review-broker-*"}
  ArnNotLike: {"aws:PrincipalArn": "arn:aws:iam::804820989669:role/*/*"}
```

`aws:PrincipalOrgID` requires membership in Anthropic's AWS organization. The value `o-xxxxxxxxxx` only stands in for the real ID: this excerpt comes from the review-only copy, and the customer runs nothing but the file offered in the Claude Console's **Connect storage** dialog box.

`sts:ExternalId` takes one of two forms. With a user profile ID set, Anthropic presents `anthropic-efs:${OrganizationId}:${UserProfileId}`; without one, it presents `anthropic-efs:${OrganizationId}`. The transcripts role applies the same rule.

`sts:SourceIdentity` makes the session state its purpose. Anthropic puts the job's name there, and CloudTrail records it.

`ArnLike` limits callers to roles in account `804820989669` whose names match `anthropic-review-broker-*`, and `ArnNotLike` excludes any role under a path.

The transcripts role keeps this structure and changes two values. Its callers must match `anthropic-storage-broker-*`, again with no path and in the same account and organization, and its accepted identities are `anthropic-efs-transcripts`, `anthropic-efs-transcripts-removal` and `anthropic-efs-transcripts-check`.